**`anthropic-version` and `anthropic-beta` on Get Slack Workspace**

`anthropic-version` and `anthropic-beta` are the two optional headers that Get Slack Workspace accepts. This Claude API endpoint, `GET /v1/organizations/claude_tag/slack_workspaces/{id}`, is in beta and returns one Slack workspace connected to Claude Tag. `anthropic-version` is a string, and `anthropic-beta` is an array of `AnthropicBeta` values. The example request sends them as follows:

```
anthropic-version: 2026-10-21
anthropic-beta: experimental-claude-tag-2026-10-21
```